Fatima is building an internal admin screen with a "Next" button under a table of her organization's webhook endpoints. The first Claude API response fills the table, but she does not know how to ask for the rows that follow, or when to grey out the button.

The beta call `GET /v1/organizations/webhooks` pages with cursors, which are object IDs that mark a position in the list. Each response includes `last_id`, the final ID in its `data` array. Sending that value as the `after_id` query parameter returns the page immediately after that object. The boolean `has_more` tells her whether more endpoints follow in list order, so the button is disabled when it is `false`. With the previous `last_id` stored in `LAST_ID`:

```bash
curl "https://api.anthropic.com/v1/organizations/webhooks?after_id=$LAST_ID" \
    -H 'anthropic-beta: webhooks-2026-10-07' \
    -H "Authorization: Bearer $ANTHROPIC_API_KEY"
```

Every page request needs the beta header.